**A failed request in the logs that the user never saw**

A platform engineer reviewing traffic logs spots a 400 response to a Claude Code request, followed by a near-identical request that succeeded. The developer who ran that session reports that nothing went wrong. The refusal read:

```text
role 'system' must precede an 'assistant' message or end the array
```

Claude Code sends some of its reminder and attachment text as system messages inside the conversation. When the Claude API refuses the position of one of those messages, Claude Code retries the request once and sends that text as ordinary user messages instead. Related placement wordings from the API, such as `use the top-level 'system' parameter for the initial system prompt`, get the same recovery.

The version matters here. Before v2.1.280, Claude Code didn't recognize the `role 'system' must precede` wording, so the error appeared to the user and later turns kept failing.